All day long, a laundromat chain's support bot sends the same 480-token instructions to Claude Haiku 5.5. The developer is proud of how lean they are and has left out a few worked examples to keep the bill down.

Adding those examples may lower it. Prompt caching on the Claude API reuses a repeated prefix, but only when the prompt reaches the model's minimum, which is 512 tokens for Claude Haiku 5.5. At 480 tokens, every request is billed as uncached input. Expanding the prompt to the minimum and setting `cache_control` lets repeat requests be served by cache reads, which cost much less than uncached input tokens, at a price that differs by model. The longer prompt can therefore cost less overall. This applies to prompts that are reused often and fall only slightly short.